**Server-managed settings for MCP lists in Claude Code**

Server-managed settings are a Claude Code delivery channel that an administrator controls from the claude.ai admin console. Two of the settings they can carry govern MCP servers: `allowedMcpServers`, the allowlist of permitted servers, and `deniedMcpServers`, the denylist of blocked ones. Because server-managed settings count as a managed settings source, they are suitable for enforcing these lists across an organization. The `managed-mcp.json` file, which deploys a fixed server set, is an exception and cannot be set through server-managed settings.